The ES256 option in a library or service is the first fix to try when Sign in with Claude (beta) ID tokens fail on algorithm. It applies when the library expects RS256 but is capable of verifying ES256. Its reach is limited to what the library accepts. Anthropic keeps signing the app's tokens exactly as before, because only the app's **ID token signing algorithm** switch in the Claude Console changes the signing algorithm.